**I run IT for a company where several departments now build things with AI. What controls would Netlify Enterprise give me over those projects?**

The Claude Marketplace listing for Netlify Enterprise names four things: SSO (single sign-on), role-based access, audit logs and enterprise-grade security. It presents them under the heading "Give every team a secure, governed platform". The stated purpose is that AI-built projects meet the same bar as everything else an organization ships. For an IT lead, the claim is that an app which one department built with Claude and deployed on Netlify Enterprise is held to the standard of the company's other releases. The description "enterprise-grade" is the listing's own wording.